Getting thumbnails onto the cards of an MCP app carousel takes three steps: fetch each image server-side inside the tool handler, place it in the JSON payload as a `data:` URL, and render the card's image from that URL. Adding `referrerpolicy="no-referrer"` serves as a fallback. The steps are needed because the Content Security Policy (CSP) of the widget's iframe blocks remote `img-src`. This guidance is given in the widget-templates reference of `build-mcp-app`, a skill in the mcp-server-dev plugin of anthropics/claude-plugins-official.